**Q: What did Claude Code 2.1.290 add to help mod authors check their hooks and pick theme colors?**

Two things. First, `claude plugin validate` was extended to list each hook that a mod registers at a gating site, together with whether that hook has a `.catch`. When the command runs with `--json`, this list appears as `gatingHooks`. Second, Claude Code 2.1.290 added two types, `ThemeKey` and `Color`, to the plugin hooks typings. With them, an editor lists the theme colors that a mod's drawing can name. The validation change tells you which gating hooks have a `.catch` and which don't, while the typings change puts the available theme colors in your editor.